When the code to check for vulnerabilities is a pull request, one commit, or what has changed on a branch, the analysis can be aimed at just that target while research agents continue to read the entire repository for context rather than the diff alone. The beta Claude Security plugin for Claude Code offers this as Scan Changes, which applies the analysis used by its full-repository option, Scan Codebase.